Lucía, a wedding photographer, has just moved her memories from another AI service into Claude and wants a quick way to find out whether her shot lists and editing preferences came through. She was planning to quiz Claude item by item.

Claude's memory import offers a shortcut. After the import, the "See what Claude learned about you" button starts a new conversation with this prompt:

```
I updated my memory. What did you learn about me?
```

Timing matters if her account uses the legacy memory experience, recognizable by Memory appearing in Settings > Capabilities: there the updated memory shows up within 24 hours of the import. Memory imports are experimental, and Claude's memory focuses on work-related topics, so the reply may leave out some of what she pasted.